**Which log shows that a key registration was deleted?**

To trace the removal of an encryption key registration on Claude Models on Google Cloud (Anthropic managed), search Google Cloud's Admin Activity audit logs for `DELETE /v1/organizations/external_keys/{external_key_id}` activity. Data Access logs, where most of this service's routes are recorded, are the wrong place to look. The same holds for creating, updating, reading and listing registrations, because every route under `/v1/organizations/external_keys` has Admin Activity as its audit log type.